**The `.anthropic-memory-store` marker file**

`.anthropic-memory-store` is a marker file found in every memory store directory of a self-hosted Claude Managed Agents sandbox. Those directories sit under `/mnt/memory/` and are synced by `EnvironmentWorker`, the Python, TypeScript or Go SDK worker. Leave the file alone: if the marker is missing or has been altered, the worker won't sync that directory.